**Q: I included `zoom_video_sdk_def.h` in my Zoom Video SDK Linux project, but I don't seem to have the full user class. Which headers am I missing?**

According to the Zoom plugin's video-sdk/linux skill (anthropics/knowledge-work-plugins), `zoom_video_sdk_def.h` only forward-declares classes, meaning it names them without defining their members. The full definitions come from other headers:

```cpp
#include "zoom_video_sdk/helpers/zoom_video_sdk_user_helper_interface.h"    // IZoomVideoSDKUser full definition
#include "zoom_video_sdk/helpers/zoom_video_sdk_audio_send_rawdata_interface.h"  // Virtual audio classes
#include "zoom_video_sdk/helpers/zoom_video_sdk_video_source_helper_interface.h" // Video source/sender
#include "zoom_video_sdk/zoom_video_sdk_chat_message_interface.h"  // IZoomVideoSDKChatMessage
```

For `IZoomVideoSDKUser`, the first one is what you need. The first three live under `helpers/`, while the chat message header does not. The skill cautions that the forward declarations may change between SDK versions, so always verify which headers hold the full class definitions in your version.